`mcpScheduledTaskApprovalLifetimeDays` sets how many days a scheduled task in Claude Desktop on 3P (third-party deployments) reuses a persistent MCP tool approval. How the key is delivered matters. If it comes from the bootstrap server, the server that returns configuration to the app, scheduled tasks ask for approval again after each app start until the app has fetched the configuration.